The start tool and the wait tool are two different tools in a Claude Fable 5.1 coding agent whose lead keeps working during delegation. The start tool launches a subagent and returns immediately. The wait tool is separate, and the lead agent calls it to wait for a subagent's result. Results themselves are passed back to the lead in a later `user` message once they are ready.